**Q: I assumed a single `./start.sh` in the claude-quickstarts self-hosted Docker demo would fan out and run many sessions in parallel. Doesn't it?**

No, one poller serves one session at a time. The script `start.sh` launches `ant beta:worker poll` with `on-work.sh` as its `--on-work` script, which runs for each claimed work item. The `ant` CLI stops a work item as soon as that script returns, so `on-work.sh` stays attached to the session's container until the container exits. To get concurrency, run `./start.sh` once for every simultaneous session you want, in several terminals or on several hosts. The self-hosted environment is a queue and spreads sessions across those pollers.